The policy-starter skill, in the ai-governance-legal plugin of Anthropic's claude-for-legal repository, tells Claude not to pick the hard calls for the attorney when drafting an AI usage policy. Its example, "Should paralegals be permitted to use AI for first-draft work?", is treated as a `[review]` item, meaning a choice flagged for a person, and not as a recommended position. Claude is likewise told not to recommend a specific vendor, tool or consequence. Those get a `[review]` flag with context on what a typical decision would be, not on what the user's decision should be.